How long will someone wait after uploading a video? A product designer sketching the progress screen for a sales-training app wants measured numbers before choosing what the screen says.

The `scribe` skill in the Zoom plugin for Claude reported observations from a deployed sample using fast mode, the synchronous single-file call in Zoom AI Services Scribe:

| MP4 size | Observed completion |
|---|---|
| ~17.2 MB | about `26s` |
| ~38.6 MB | about `26-37s` |
| ~59.2 MB | about `32-34s` on the backend |

These are observations from that sample, and one more came with them. Some ~59.2 MB browser requests still surfaced as a frontend `504`, a gateway timeout status, while backend logs later showed `200`, a success status. The designer's screen has to allow for a large file finishing on the backend even though the browser displayed an error.